A retailer's alerting pipeline labels every 429 from Anthropic's Compliance API as "quota exceeded". To filter out false alarms on huge local session transcripts, a developer added a string match on the words "Too many large session transcripts".

That match is fragile, because message text might be reworded. Status and type can't separate the cases either: the "Server busy reading large transcripts" error uses status 429 and type `rate_limit_error`, the same as real rate-limit responses. Its identifier is the error code `transcript_read_server_busy` in `error.details.error_code`. In Python, with `status` as the HTTP status and `body` as the parsed JSON response:

```python
details = body["error"].get("details") or {}
server_busy = (
    status == 429
    and details.get("error_code") == "transcript_read_server_busy"
)
```

When `server_busy` is true, no request budget was exceeded, so the pipeline should skip the quota alert. Only `GET /v1/compliance/apps/sessions/local/{session_id}/messages` returns this error.